Counting "started running" notifications does not count sessions in Claude Managed Agents, because one session sends another each time its status moves to `running`. That webhook (beta) is `session.status_run_started`, which corresponds to `session.status_running` on the event stream. When the session instead meets a transient error and begins an automatic retry, the webhook to expect is `session.status_rescheduled`.